A policy file refusal in Claude Approvals is a message saying that Approvals rejects something in a policy file, such as the root `.claude/approvals.yml`. Claude Approvals is the check on GitHub pull requests that reports who still has to approve. One refusal is enough to make the whole policy file unusable, including the parts that the message doesn't mention. Every refusal therefore needs a fix. When the broken copy is the pull request's own, the messages are under **Policy files in this change** in the check's summary.